**I'd like to show each workspace override as a percentage of the org limit. Is a second API call needed?**

One call is enough. In the default response from `/v1/organizations/workspaces/{workspace_id}/rate_limits`, the workspace endpoint of Claude's Rate Limits API, every limiter listed has four fields: `type`, `value`, `org_limit` and `source`.

```json
{
  "type": "requests_per_minute",
  "value": 1000,
  "org_limit": 4000,
  "source": { "type": "workspace" }
}
```

`value` is the workspace's override, and `org_limit` is the organization-level value for that same limiter, which makes this one 25%. Check before dividing, because `org_limit` is `null` when the organization has no configured limit for that limiter type. `source` says where `value` comes from, and in the default overrides-only response it is `{"type": "workspace"}`.